**Q: I bookmarked the Claude Opus 5 system card a while back. We're now evaluating Claude Opus 5.5, so is my bookmark still the one to read?**

Keep it for Claude Opus 5, and add a second bookmark for Claude Opus 5.5. Anthropic documents the two models in separate system cards:

- Claude Opus 5 System Card: https://www.anthropic.com/claude-opus-5-system-card
- Claude Opus 5.5 System Card: https://www.anthropic.com/claude-opus-5-5-system-card

The addresses are easy to confuse at a glance. One has `opus-5` directly before `-system-card`, and the other has `opus-5-5`. For your evaluation, open the one with the doubled 5, which holds the detailed documentation of Claude Opus 5.5.